**Q: So all my files are translated and I expect a mountain of compiler errors. How does the Claude Code Migration Kit deal with those?**

That is Step 4, Compile, run by `prompts/05-survey-build.md`. One survey build runs the compiler across everything and grades the whole translation. Its error list becomes a machine queue, sliced by module, and fixer agents work through that queue.

The fixers do not have compiler access. The kit bans expensive operations by configuration, and the bans live in `templates/settings.json`, which the human has already copied to the target repo's `.claude/settings.json` before prompt 03 and which stays active through Step 4.